Design and Slides let users of Claude for Government make designs and decks. These open on the user's device, outside the sandbox, which is the local virtual machine that runs Claude's shell commands and code in Chat and Cowork. Claude Desktop stores the designs and decks in its application data directory: `%LOCALAPPDATA%\Claude-3p` on Windows, `~/Library/Application Support/Claude-3p` on macOS, and `~/.config/Claude-3p` on Linux.